**Q: I'd like Claude to buy supplies through computer use. Can I paste my account password into the prompt and let it check out alone?**

Avoid both parts of that plan. Keep sensitive data such as account login information away from the model when it uses the computer use tool, because withholding it helps prevent information theft.

Checkout needs a person as well. Ask a human to confirm any decision that might have meaningful real-world consequences, and any task that requires affirmative consent. Completing a financial transaction is one such task, and so are accepting cookies and agreeing to terms of service, which a shopping flow may also present. Have your application pause at those steps until someone approves.